**How many places does the region appear in a hand-built InvokeModel call?**

*I'm templating raw HTTP requests for Claude on Bedrock and want to parameterize them properly.*

Two: the hostname and the SigV4 signing scope. The model ID is a separate variable that lives in the URL path. For the US regional endpoint on Amazon Bedrock's `bedrock-runtime`:

```bash
curl https://bedrock-runtime.us-west-2.amazonaws.com/model/us.anthropic.claude-opus-5-6/invoke \
  --aws-sigv4 "aws:amz:us-west-2:bedrock" \
  -u "$AWS_ACCESS_KEY_ID:$AWS_SECRET_ACCESS_KEY" \
  -H "x-amz-security-token: $AWS_SESSION_TOKEN" \
  -H "content-type: application/json" \
  -d '{
    "anthropic_version": "bedrock-2023-05-31",
    "max_tokens": 1024,
    "messages": [{"role": "user", "content": "Hello, world"}]
  }'
```

`us-west-2` fills both slots, and it is a region that the `us.` prefix covers. The JSON body holds `anthropic_version`, `max_tokens` and `messages`, with the version set to `bedrock-2023-05-31`.